**Fields of a BetaTelemetryDestination in the list response**

BetaTelemetryDestination is the object type in the `data` array of List Telemetry Destinations, the beta Claude API endpoint `GET /v1/organizations/telemetry_destinations`. In the endpoint's example 200 response, a destination has `id`, `type`, `display_name`, `endpoint_url`, `header_names`, `state`, `traces`, `delivery_health`, `workspaces`, `created_at` and `updated_at`. The excerpt below omits the nested `traces` and `delivery_health` objects.

```json
{
  "id": "id",
  "created_at": "2019-12-27T18:11:19.117Z",
  "display_name": "display_name",
  "endpoint_url": "endpoint_url",
  "header_names": [
    "string"
  ],
  "state": {
    "type": "enabled"
  },
  "type": "telemetry_destination",
  "updated_at": "2019-12-27T18:11:19.117Z",
  "workspaces": {
    "type": "all"
  }
}
```